**Extending Claude Code with external data and tools**

Teams that want more context and functionality in their development environment can connect servers for external data sources and tools to Claude Code. Some of these integrations fall short of enterprise security standards, a caution that Anthropic raises in "Scaling agentic coding across your organization". The servers follow an open standard that Anthropic released to make such connections between AI models and outside systems uniform, the Model Context Protocol (MCP).